An administrator at a market research firm keeps a home-made cost sheet that multiplies input and output tokens by their prices. The team is about to have Claude crunch survey files in a sandbox thousands of times a month, and she wonders whether her sheet covers everything.

It is missing one line. The Claude API's code execution tool, which lets Claude run code such as pandas against mounted files, bills for more than tokens. It also charges for sandbox container time at an hourly rate, once usage passes a free monthly allowance. The pricing page is where to look up the details.

For an occasional query on one file, this charge is negligible. For a team that leans on code execution heavily, container time belongs in the accounting, and a savings comparison based on tokens alone leaves it out.